Network connectivity to api.anthropic.com, and an API key that is valid and still has quota available, are the things to check when the end-to-end tests of the Claude Agent SDK for Python time out. These tests make real calls to the Claude API. The advice comes from the troubleshooting part of the README in the `e2e-tests/` directory of anthropics/claude-agent-sdk-python.